A sales representative gets a new phone on Monday morning and can no longer pass the second sign-in check for her work accounts. She has a client call coming up and dreads waiting for a technician to reach her ticket.

If her company runs Serval, the request can be handled in chat. Serval is an AI-native service management platform powered by Claude and listed on Claude Marketplace. Its listing says it handles password resets, MFA (multi-factor authentication) resets, and access requests where employees work, "without a human in the queue." The representative would ask in Slack or Microsoft Teams, where Serval's help desk agent resolves requests. One condition applies: the agent uses only workflows that admins have approved and published, so her company's admins need to have published one that covers the reset.